Halfway through a supplier lookup, a furniture maker's sourcing agent goes silent. Claude had taken a turn, run a web search, and begun writing the shortlist when the reply was cut with `linked_organization_billing_unavailable`. The agent's developer wonders whether the cost lands on the furniture maker, on the developer, or on nobody.

The agent uses linked billing in Claude Platform OAuth (beta), so Claude API requests are charged to the customer's organization. The rule splits the request in two. A step that had already finished, here Claude's turn before the web search, is paid by the customer. The reply that was cut is paid by no one.

So the furniture maker can see a charge for this request despite getting no shortlist. To resume, ask them to buy credits on their Billing page in the Claude Console or to check their account.